# What a dynamic workflow costs in Claude Code

A dynamic workflow in Claude Code is a JavaScript script, written by Claude for the task you describe, that orchestrates many subagents while a runtime executes it in the background. Each of those agents consumes tokens. One run can therefore use meaningfully more tokens than handling the same job in an ordinary conversation, and the usage counts toward your plan's usage and rate limits.

A trial is the way to gauge the spend in advance. Before committing to a large task, point the workflow at a small slice of it: a single directory in place of the whole repository, or a narrow question in place of a broad one. The `/workflows` view lets you stop a run at any moment, and completed work is usually kept.

You can also influence the agent count before the script exists. The size guideline tells Claude how many agents to aim for when it writes a workflow, and the `small` value keeps runs to fewer agents. Claude Code passes the guideline to Claude as advice. It is not a cap, so a prompt asking for a different scale wins, and the runtime's agent caps apply whatever the guideline says.

During execution, Claude Code flags unusual growth. The run's progress line, in the task panel below the input box, shows `Large workflow` once the workflow schedules more than 25 agents or its projected token total passes 1.5 million. The warning refers you to `/workflows`, where you can stop the run, and it neither pauses nor limits anything. Choosing a size guideline yourself changes the agent threshold, and sessions with ultracode on don't display the warning.